A help desk technician is walking an inspector through adding a reusable workflow to Claude over the phone. He says to look for **Create a plugin**, but she sees nothing with that name, only buttons that mention skills. Both use Claude Desktop in Claude for Government.

The mismatch comes from the app version. On Claude Desktop versions earlier than 19.39161.0, the three skill actions carry different labels: **Create a skill** in place of **Create a plugin**, **Upload skill** in place of **Upload plugin**, and **Save skill** in place of **Save plugin**. A skill here means instructions that Claude loads when a task matches them. The inspector selects **Create a skill** to write hers, provided her administrators let members create skills.